**I'm a regulatory writer and practically live in tracked changes. My understanding is that Claude for Microsoft 365 lets me mark up a document right where I'm working. True?**

True. Anthropic's Claude Science product guide lists Claude for Microsoft 365 as best for in-place drafting, redlining and review across the Microsoft suite, with medical writing, regulatory and clinical operations staff as its primary users. The product puts Claude inside Word, Outlook, Excel and PowerPoint via add-ins. One example in the guide describes your role exactly: a regulatory writer can redline a Module 2 summary with tracked changes and turn the gap analysis into a slide without leaving the app.